Two chairs sat empty this afternoon at Rosa's hair salon because clients never arrived, and she does not want tomorrow to go the same way. Beauty Salon CRM by MakeBox, a plugin in the Claude marketplace, has a component called `salon-no-shows` for missed visits. It does four things: it lists the salon clients who missed a visit, notes who came and who did not, confirms tomorrow's visits, and writes a friendly message with a new time. Its description says to use it when a salon asks who did not show up. Rosa can ask that question in the chat, get the list, and have a friendly note written with another time for each missing client. The plugin relies on a CRM connected through MakeBox: MakeBox CRM or her own GoHighLevel.